**Q: After changing inference providers, our self-hosted Claude Managed Agents feel slower. They all still have `speed` set to `"fast"` and nothing is erroring. What happened?**

Your server has probably stopped accepting fast mode for that model, which can happen after a provider switch. When it does, existing agents that request fast mode keep working at standard speed, and no error tells you about the change.

Check how the new provider handles fast mode. It isn't available with `vertex`. With `bedrock`, or with a model gateway in a format other than `anthropic-messages`, it is off by default. You can also tell when saving: an agent with `speed` set to `"fast"` fails to save with `fast speed not supported for model` if the server doesn't accept it.